Section 8.3, Adverse Events and Serious Adverse Events, of `FDA-Clinical-Protocol-Template.md` in the anthropics/healthcare clinical-trial-protocol skill has nine subsections. They are 8.3.1 Definition of Adverse Events (AE), 8.3.2 Definition of Serious Adverse Events (SAE), 8.3.3 Classification of an Adverse Event, 8.3.4 Time Period and Frequency for Event Assessment and Follow-Up, 8.3.5 Adverse Event Reporting, 8.3.6 Serious Adverse Event Reporting, 8.3.7 Reporting Events to Participants, 8.3.8 Events of Special Interest, and 8.3.9 Reporting of Pregnancy.